A request of 9K tokens and a request of 900K tokens were billed at an identical per-token rate once Anthropic made 1M context generally available, because no multiplier was attached to length. The standard rates that covered the entire window were $3/$15 per million tokens on one model and $5/$25 per million tokens on the other. The lower pair belonged to Claude Sonnet 4.6 and the higher pair to Claude Opus 4.6.